A generalist investor looked at a software company last month and is now studying a chain of clinics. He worries that a generic list will miss what matters in an unfamiliar industry. The `dd-checklist` skill from the private-equity plugin in Anthropic's anthropics/financial-services repository tells Claude to add relevant diligence items automatically, based on the target's sector:

- **Software/SaaS**: ARR (annual recurring revenue) quality, cohort analysis, hosting costs, SOC2
- **Healthcare**: regulatory approvals, reimbursement risk, payor mix
- **Industrial**: equipment condition, environmental remediation, safety record
- **Financial services**: regulatory capital, compliance history, credit quality
- **Consumer**: brand health, channel mix, seasonality, inventory management

For the clinics, the healthcare items would join the checklist. The sector is among the details that the skill has Claude ask for in its first step, when it scopes the diligence.